A hotel's lobby assistant restarts overnight, and the guest who speaks to it first in the morning sends a request for which nothing is cached yet. That cache miss adds delay before Claude's reply starts. The developer can soften it by getting the assistant's system prompt or tool definitions into the Claude prompt cache ahead of any real traffic, which can shorten time-to-first-token (TTFT) on that opening exchange. Claude prompt caching calls this technique cache pre-warming.